**Making sure a newly added MCP server handles the request**

During a Claude Code session, Claude picks the relevant tools itself, so prompts normally leave MCP (Model Context Protocol) servers unmentioned. That matters when you are testing a new server, since a question about the Claude Code docs could also be answered by web fetch. To be certain the new server is the one exercised, mention it by its registered name. After starting a session with `claude`, you might type "Use the claude-code-docs server to look up what MCP_TIMEOUT does".